**Saving a copy before the move**

Henrik teaches secondary school chemistry and is leaving his current AI assistant for Claude. It holds notes about his courses and lesson formats, and he wants a lasting record of them, not only text passing through his clipboard.

The first step of a memory import into Claude, exporting from the current service, allows for this. If that service supports generating files, Henrik can also ask it to export his memory as a Markdown file and save the copy for his records.

The import itself takes pasted text. He opens Claude's import flow on the web or in Claude Desktop, pastes the exported text into the text box and clicks "Add to memory." Imports are experimental, and Claude may not always successfully incorporate imported memories, while the Markdown file preserves the original export.